# Memo to a new teammate: four jobs the API leaves to us

Welcome. Our agent uses Claude's browser use tool (`browser_toolset_20260801`) with `claude-sonnet-5-5`. It is a client toolset, so no browser action runs on Anthropic's side. Our executor, the service that performs the calls, owns the following work.

**Keeping the reference map.** When `read_page` or `find` runs, we label elements with tags like `[ref_5]`. We choose the labels, remember the node behind each one (an accessibility-node ID, a stored selector or similar), and act on that node when the label returns. Please never renumber a tab's labels before it navigates, because references Claude already holds would be invalidated silently.

**Noticing dead references.** A reference is good only in the tab that produced it, and only until that tab navigates or its DOM changes materially. The API has no means of spotting a stale or unknown one. We return an error result, for example `Error: ref_3 is stale or not found on the current page. Re-read the page to get fresh references.`, after which `claude-sonnet-5-5` reads the page again.

**Finding the frame.** Some content often lacks a useful accessibility node: canvas-rendered interfaces, embedded video, remote-desktop surfaces, heavily virtualized lists and elements in cross-origin iframes. There the model looks with `screenshot` and `zoom` and clicks by coordinate. Deciding which frame that point lands in is our task.

**Sizing images.** An oversized screenshot or zoom image gets rejected, since the API does not downscale toolset images. Two ceilings matter: the model's image size limits, and a tighter per-image limit for requests containing more than 20 images. We resize first, then undo the factor on the way back. If we halved the image, we double `x` and `y` before clicking.